**Briefing: What Claude Marketplace Offers to Customers**

Anthropic announced in its claude.com changelog, in an entry titled "Claude Marketplace is now available," that Claude Marketplace had become available. The entry is filed under the product Claude and the feature Plugins. Claude Marketplace gathers three kinds of offerings in one place:

1. Connectors and plugins.
2. Claude-powered agents and products.
3. Service partners.

For the first category, Anthropic gave a count: customers can choose from more than 2,000 connectors and plugins. That number describes connectors and plugins, and it is stated as a lower bound ("more than 2,000"), not an exact total.

For the second category, Anthropic described a way to pay. A customer with committed Anthropic spend can put a portion of that commitment toward agents and products offered through Claude Marketplace. The wording is "a portion of your committed Anthropic spend," so the arrangement covers part of the commitment. Anthropic named four companies as examples of those whose agents and products can be bought this way: CrowdStrike, Cursor, Harvey, and Snowflake. The phrase "companies like" marks these four as examples, not as the full list.

The third category, service partners, sits alongside the other two, so a customer browsing Claude Marketplace finds connectors and plugins, Claude-powered agents and products, and service partners together.